**We put "Sent at 14:02:07" in the same block as the customer's message and flagged that block for caching. The huge policy text above it is identical every time, so why does Claude never reuse it?**

The send time is the cause. Claude prompt caching stores an entry as a hash of everything up to and including the block that carries `cache_control`, so the timestamp is part of that hash and no two requests match.

The system then looks backward through your policy blocks, but it searches for entries that earlier requests wrote, and writes occur only at breakpoints. Since the policy text never had one, nothing is found. Each request pays for a fresh cache write and none gets a read. Move `cache_control` to the last policy block, ahead of the timestamp.